Who draws the video on screen is the question that divides custom meeting interfaces built on the Zoom Meeting SDK for Windows. If the SDK draws it, the app works through `ICustomizedVideoContainer`, the SDK-rendered approach. If the app draws it from raw frames, it works through `IZoomSDKRenderer`, the self-rendered approach. Neither path is available without Custom UI mode (`ENABLE_CUSTOMIZED_UI_FLAG`). This two-way split, called fundamentally different, comes from the Meeting SDK (Windows) skill in the partner-built Zoom plugin of anthropics/knowledge-work-plugins.